**Q: Once I've agreed an attribution definition with the Common Room roi-attribution skill, I can reuse it in a later session, yes? Next time I'll be asking about a full quarter across many reps.**

Yes. The skill keeps the agreed definition as text that you can paste into a later session. Every answer starts with `Definition: <name>`, followed by any overrides for that particular question.

A quarter or more across many reps is what the skill calls a window-wide question. For those, it sizes the rep actions before proposing a definition, so that you aren't asked to confirm timing rules that can't be applied.